Demonstrated expertise in a specific product area is what a partner badge signals, and Anthropic uses such badges to recognize certifications that people have completed. Whichever route a person takes toward a credential, the first step is a foundation-level certification, and the professional level comes after it. That sequence applies to every path in the Claude Certification Program.